Staff at a marketing agency on Claude Enterprise keep uploading their own instruction packs to claude.ai and Claude Cowork. The admin tracks them in a spreadsheet and wants an automated check so that manual reading isn't the only line of defense.

These packs are custom Agent Skills, and Claude Enterprise organizations can turn on automated security scanning for them in claude.ai and Claude Cowork. The control is the **Plugin security scanning** setting. It is on the Policy settings page under **Organization settings** in claude.ai, at `https://claude.ai/admin-settings/plugins/policy`.

If scanning is available to the organization, the admin should turn it on. It then applies to Skills that members upload or edit afterward. Scanning complements the manual review checklist and doesn't replace it, so reviewers still read each Skill's directory, run scripts in a sandboxed environment and check for hardcoded credentials before deployment.